For a terminal study helper, a developer wants students to see only the agent's words. Printing whole events fills the screen with object dumps, tool activity and status changes.

A Claude Managed Agents event stream mixes event kinds, and the Anthropic Java SDK (beta sessions API) supplies checks to tell them apart. The method `isAgentMessage()` picks out messages from the agent, and `asAgentMessage()` gives the typed form. A message's content is a series of blocks, and `block.text()` is present when a block holds text:

```java
try (var stream = client.beta().sessions().events().streamStreaming(session.id())) {
    for (var event : stream) {
        if (event.isAgentMessage()) {
            event.asAgentMessage().content().forEach(block ->
                block.text().ifPresent(textBlock -> System.out.print(textBlock.text())));
        }
    }
}
```

Because of `ifPresent`, blocks without text print nothing. Looping over the stream this way requires Java SDK 3.3.0 or later; a full loop also handles idle and terminated events.